When an MCP server is unauthenticated, every caller that polls the same event name with the same arguments uses a single shared lease, the SDK's renewable record of a poll subscription. This follows from how SEP-3415, the MCP Events Extension created 2026-10-05, identifies leases in its non-normative SDK guidance. Three parts go in: the principal or null, the event name, and a canonical hash of the arguments, written `(principal-or-null, eventName, canonicalHash(arguments))`.